A candle maker's developer is writing validation rules for the JSON that describes where Claude's Slack settings originate. He declares every entry as an object with a `type` field, and the first real response fails on one key.

That key is `instructions`. In the Claude Tag API, a beta for Claude Enterprise organizations only, a channel read with `include_inherited` set to `true` returns `sources`, the origin of each setting. Instructions join every level's text, so their source is an array, even with a single entry:

```json
{
  "sources": {
    "instructions": [{ "type": "slack_default" }],
    "environment_id": { "type": "default" },
    "guest_policy": { "type": "default" },
    "reply_mode": { "type": "default" }
  }
}
```

In the example response, `enabled`, `model`, `environment_id`, `guest_policy` and `reply_mode` each carry one source object. His rules need an array for `instructions`, and his code should loop over it.